PgBouncer transaction mode isn't gone for good after a self-hosted Claude Managed Agents deployment leaves it for the 0.20.0 upgrade. You can return to it under two conditions: you are sure that you will keep 0.20.0, and PgBouncer is version 1.26 or later. When you first leave it, whether for a direct database connection or for session mode, wait for any restart to finish and then start a session to check that the servers work.